A dashboard meant to chart tokens consumed and money spent will find no such numbers in the transcripts that Anthropic's Compliance API returns for on-machine (local) or cloud (remote) sessions. Latency is missing from those transcripts as well. For two of the three measures, token usage and cost, the interface that provides them is the Claude Enterprise Analytics API.